# Worked example: following one previewed reply in Claude Managed Agents

A client has opened a Claude Managed Agents stream (beta, header `managed-agents-2026-04-01`) with event deltas enabled for `agent.message`, so it receives a live preview of the reply. The turn begins with one `session.status_running` event. It completes normally, and its model request produces events in this order.

1. `span.model_request_start` arrives.
2. An `event_start` gives the type and `id` of the upcoming event, and the client notes the `id`:

```json
{"type": "event_start", "event": {"type": "agent.message", "id": "sevt_01abc..."}}
```

3. Suppose two `event_delta` events follow, both with `event_id` `sevt_01abc...` and `delta.index` 0. The first has `delta.content.text` equal to `"Here is "`, which creates the map entry at `("sevt_01abc...", 0)`. The second carries `"the summary"`, which is appended, and the screen shows `Here is the summary`.
4. The buffered `agent.message` arrives with `id` `sevt_01abc...` and `content[0].text` equal to `Here is the summary of the repo.` The client matches on `id`, throws away the accumulated preview, and renders the message's content.
5. `span.model_request_end` closes out the request.

One value ties the steps together: `event_start.event.id`, the `event_id` of every delta, and the `id` of the buffered message are always identical.

In step 4 the final text is longer than the preview, which is permitted. The deltas for one `(event_id, index)` key, concatenated in the order received, are guaranteed to be a prefix of `content[index].text`. They may be less than the whole, because deltas might be shed under load.

Had the turn made a second model request, the five steps would repeat without another `session.status_running`.